**Message threads with Anthropic's AWS TypeScript package: did they ship in 1.0.0 or later?**

Later, by one day. API support for message threads was added in version 1.1.0 of the AWS SDK package in Anthropic's TypeScript SDK repository (`packages/aws-sdk` in `anthropic-sdk-typescript`), released on 2026-10-22. Version 1.0.0, dated 2026-10-21, had added support for the new API version 2026-10-21 and was marked as a breaking change. Anyone upgrading from a 0.x release to 1.1.0 for message threads therefore passes through that breaking change along the way.